**Q: Every time a new regulation comes out, do I need to explain our products and my instructions to Claude from scratch?**

No. Save your regulatory working folder as a project in the Claude desktop app. The working folder is the folder on your machine that holds the regulation, your product descriptions and your current policies, which you select with **Add folder**.

Once it is saved as a project, your product context, instructions and memory stay attached for the next rule that drops. Claude Cowork continues to read from the folder and to write the applicability brief and action table back to it, so the next analysis begins with your company's context already in place.